"PowerPoint, current fonts" and "PowerPoint, basic fonts" are the two PowerPoint options under Download in Claude Slides, the feature that builds decks in a conversation with Claude. Both save the deck as a PowerPoint file, and they differ in the fonts. The basic fonts version replaces the deck's fonts with ones that every computer has.